A plant-nursery marketplace keeps a repository of setup jobs for its care-tips assistant on Claude Platform. One step is still planned as a manual checklist item: connecting the company's cloud-held key so that stored data is encrypted with it. The developer wants to know who can do this step and whether it can join the automated ones.

The feature is customer-managed encryption keys (CMEK), under which Anthropic encrypts certain data at rest with a key from the customer's AWS KMS, Google Cloud KMS, or Azure Key Vault. On Claude Platform, setting it up takes the Organization Admin role. The key can also be added and attached with the Admin API, which suits a scripted job.

That job should be reviewed before it runs, because a key can't be removed or replaced once attached. Eligible organizations get CMEK turned on through their Anthropic account team.